**Do I need the two-apply routine just to drop a Claude Tag channel from Terraform's management?**

I remember something about deletion protection forcing two runs.

No, two applies are for removing the Slack channel from Claude Tag. The `anthropic_beta_claude_tag_slack_channel` resource has deletion protection, so the first apply sets `deletion_protection = false` (and `enabled = false`, except with a restricted compliance configuration), and the second destroys the resource, which can't be undone.

To stop managing the channel and keep it, one apply is enough. Replace the channel's resource block, and any `anthropic_beta_claude_tag_bundle_target` blocks that attach Bundles, with `removed` blocks that set `destroy = false`, then run `terraform apply`. Both paths use Anthropic's Terraform provider for the Claude Tag API (beta, Claude Enterprise organizations only).